A surveyor at a land-mapping firm lost a scanned site plan and remembers showing it to Cowork. Could the developer recover it from the session transcript in the Compliance API?

No: Claude Enterprise session transcripts never return raw file bytes. Files appear only as text, with names and text contents coming through tool-call inputs and outputs. The scan's file name may turn up there, but the image will not.

What stands in its place depends on where the session ran. A local transcript, from a user's machine, replaces each image, PDF, or other binary or structured block with a placeholder `text` block whose `truncated` field is `true`, for example:

```text
[image content not shown]
```

A remote transcript, from a session in the cloud, omits the non-text block altogether.